# Checklist: before a Managed Agents async tools script runs overnight

A Python script that works at a developer's desk needs five checks before it runs with nobody watching. The script drives a Claude Managed Agents session created with `async_tools={"type": "enabled"}`, where the agent continues while tool calls are open.

**1. Who owns the session?** The turn function begins this way:

```python
def run_turn(text: str) -> None:
    message = {"type": "user.message", "content": [{"type": "text", "text": text}]}
    for event in client.beta.sessions.events.list(session.id, types=["session.status_idle"]):
        seen.add(event.id)
    client.beta.sessions.events.send(session.id, events=[message])
    # then read the stream until the turn ends
```

Marking old idles as seen keeps them from ending the new turn. Call it on a session this process created, and never for two turns at once.

**2. Who approves?** The developer-written `approve(call)` asks a person or applies a rule. With neither able to decide, it should deny. Keep it under a `threading.Lock`, map exceptions to `"deny"`, and record an allowed call before sending `"allow"`.

**3. What delays exit?** Approval threads use `daemon=True`, and tool threads are plain `threading.Thread` objects. A running tool holds the process open; a pending approval doesn't.

**4. What outlasts a network fault?** An open call waits until it is answered, so confirmations and results go through `client.with_options(max_retries=100)`. The stream loop sleeps 1 second and reconnects after a failure or early end. An `anthropic.APIError` with status 400, 401, 403 or 404 is raised instead.

**5. What outlasts a restart?** None of the four collections does: `seen` (handled event IDs), `closed` (calls with results), `asked` (custom calls awaiting the confirmation echo) and `approved` (calls this client allowed). A restartable client records each call's event ID before starting it and its result before sending it, in durable storage.